A senior banker reviewing a junior's model wants a quick way to tell whether the historical numbers were copied from the filings correctly before anyone builds on them.

The data extraction checklist in the SEC Filings Data Extraction Reference, which belongs to the 3-statement-model skill in Anthropic's anthropics/financial-services repository, includes two checks that tie the statements to one another. First, Net Income on the income statement (IS) must equal the starting Net Income on the cash flow statement (CF). Second, Cash on the balance sheet (BS) must equal Ending Cash on the cash flow statement. The checklist words them this way:

```
Verify IS Net Income = CF starting Net Income (each year)
Verify BS Cash = CF Ending Cash (each year)
```

Both apply to each year. With 3 years of history, she runs each comparison three times.